An instructional aide will sit with a small group of fourth graders while they answer two math questions, and he has a minute to learn what success looks like before they start. If the questions were built with `k12-check-for-understanding`, a skill in Anthropic's k12-teacher-skills repository that produces a 1–3 item formative check for a math standard, the row to read is `Learning goal`. It is the fourth of six rows in the meta block, the labeled rows that describe the check.

The skill's math reference file tells Claude to write this row as two sentences. They cover what a student who has this understanding can do, scoped to the confirmed focus of the check, and how that shows up in these particular items. The aide therefore gets both the target and its link to the questions.